Access Transparency can't be turned off, and on Claude Platform on AWS it is enabled as a side effect of another action. When you attach a customer-managed encryption key (CMEK), which is your own AWS KMS key, to a workspace, Access Transparency is turned on for that workspace. The exception is a workspace where it is already on, in which case it simply remains on.